Whichever transport a user picks for the TypeScript MCP server that wraps Claude Managed Agents sessions (anthropics/claude-quickstarts), the way of chatting with an agent ends up identical. The stdio checklist for Claude Desktop or Claude Code and the HTTP checklist for claude.ai finish with the same relay-mode Project instructions and the same loop of two MCP tools:

```
send_message → wait_for_idle
```